**Q: Porting a C lexer with the Claude Code Migration Kit. I can swap `isalpha()` for the target language's built-in "is alphabetic" check, since they're equivalent, yes?**

They aren't equivalent, and the kit warns against that swap. An example row for C-family sources in `templates/RULEBOOK.md`, the kit's rulebook template, covers `isalpha()` at identifier start. It notes that target helpers disagree with C's `isalpha()` on underscore and locale.

The advice is to decide explicitly which characters may start an identifier and which may continue one, and never to reach for the target's "is alphabetic" helper unchecked. The evidence comes from a migration the kit calls Run 2, where `_` was accepted at identifier start and gave error offsets that were off by one byte.